Priya maintains a small C image decoder for an open-source project, and she wants a second reader that looks for ways a crafted file could corrupt memory and then gives her an organized list of what it found. The Claude Cookbook tutorial "The vulnerability detection agent", published on April 22, 2026, builds such a tool in Python with the Claude Agent SDK and the model `claude-opus-4-7`. The agent works in three stages: it threat-models a C target, hunts for memory-safety bugs, and triages its findings into a structured report. To follow the tutorial, Priya needs Python fundamentals, including `async`/`await`, and enough C to read a 45-line file and recognize a `memcpy`. Any real target requires authorization to assess the code, so before she points the agent at the decoder, Priya confirms that she has that authorization.